**Reading `tool_use`, writing `tool_result`**

A `tool_result` block is how an application answers a Claude tool call that finishes right away, and the `tool_use` block is where it reads that call. In the Messages API, the result carries `tool_use_id` and `content`. Within an async tool loop, a quick tool that fails should be answered with a `failed` result so that the error doesn't end the loop. In Python, that block has this shape, where `tool_use_id` identifies the call:

```python
{
    "type": "tool_result",
    "tool_use_id": tool_use_id,
    "content": "list_packages failed.",
    "status": "failed",
}
```